**Why a source-account condition blocks a CMEK attach**

Anthropic's calls to your key on Claude Platform on AWS carry the source ARN and no source account. A customer-managed encryption key (CMEK) policy that tests the account therefore stops the key from attaching, so delete `aws:SourceAccount` from each of the two service principal statements. The policy must also cover the workspace: a policy with workspace lists needs it in every list, while one without lists needs a match on the workspace's ARN. The condition doing that match, which stays in place, is `aws:SourceArn`.